`client.models.list()` can serve directly as the iterable of a Python list comprehension that filters Claude models. The page object it returns from the Claude Models API auto-paginates during iteration, so `.data` should not be used for the filter. The Anthropic TypeScript SDK has the same method names, and iterating there auto-paginates too. This Anthropic Python SDK example keeps the models with vision:

```python
vision_models = [m for m in client.models.list()
                 if m.capabilities and m.capabilities.image_input.supported]
```